When a person reports only that "Video SDK isn't working" and supplies too little context, the first job is to ask the right opening questions. The Zoom plugin for Claude covers this situation with a checklist stored among the references of its video-sdk skill. That plugin is partner-built and lives in the GitHub repository anthropics/knowledge-work-plugins, and the checklist carries the title "Video SDK Triage Intake (What to Ask First)".